Migration between MCP (Model Context Protocol) server types in a Claude Code plugin is shown twice in the plugin-dev server types reference. Going from stdio to SSE (Server-Sent Events) means deploying the server and swapping `command`/`args` for a type and URL. The URL here is an example:

```json
{ "local-server": { "command": "node", "args": ["server.js"] } }
```

```json
{ "hosted-server": { "type": "sse", "url": "https://mcp.example.com/sse" } }
```

Going from HTTP to WebSocket replaces `"type": "http"` and its `https://` URL with `"type": "ws"` and a `wss://` URL. The listed benefits are real-time updates, lower latency and bi-directional communication.